Guidepoint is a plugin listed in the Claude marketplace, where it is described with the line "Real-time access to trusted expert knowledge." Its stated aim is to embed trusted expert insights directly into a user's research and decision-making workflows, in real time. The insights come from expert interview transcripts, and the marketplace page carries an "Add to Claude" button for it.